**On-call runbook: reverting a Claude Opus 4.6 service to extended thinking**

Use this runbook when a Python service on the Claude API has switched to adaptive thinking (Claude thinks when the request calls for it, with depth set by `output_config.effort`) and the team wants its earlier extended thinking setting back (a fixed budget in `budget_tokens`).

**Step 1. Confirm the model.** The model decides whether a revert is possible. Continue if the service calls Claude Opus 4.6 or Claude Sonnet 4.6. Stop if it calls a Claude 4.7 or later model, because no rollback exists there.

**Step 2. Wait for a turn boundary.** Restore the budget between turns of a conversation.

**Step 3. Swap the thinking parameter.** Where the request has `thinking={"type": "adaptive"}`, put back the budget it used before:

```python
import anthropic

client = anthropic.Anthropic()

response = client.messages.create(
    model="claude-opus-4-6",
    max_tokens=16000,
    thinking={"type": "enabled", "budget_tokens": 10000},
    messages=[{"role": "user", "content": "Summarize the trade-offs of a four-day work week."}],
)

for block in response.content:
    if block.type == "text":
        print(block.text)
```

The values 10000 and 16000 are examples; use the service's own earlier numbers.

**Step 4. Expect a prompt cache miss.** The first request sent with the restored budget misses the cache. That miss is a normal result of the revert.

**Step 5. Record the debt.** The service is now on a setting that Claude Opus 4.6 and Claude Sonnet 4.6 accept but treat as deprecated. Claude 4.7 and later models refuse `"enabled"`, so open a ticket to redo the migration to adaptive thinking as part of any upgrade to one of them.